**Q: I read that Claude Models on Google Cloud (Google managed) wants the model in the URL and `anthropic_version` in the body. Do I have to arrange that myself in my SDK code?**

No. Those two differences from the Messages API need manual work only in cURL requests. The Anthropic SDK takes care of both. Keep passing `model` as an argument, and the SDK places that value in the Agent Platform endpoint URL. It also sets `anthropic_version`, choosing the API version that it uses with the Claude API. In Python:

```python
from anthropic import AnthropicVertex

client = AnthropicVertex(project_id="MY_PROJECT_ID", region="global")
message = client.messages.create(
    model="claude-opus-5-6",
    max_tokens=1024,
    messages=[{"role": "user", "content": "Hey Claude!"}],
)
```

Claude Opus 5.6 returns a 403 error unless the project has data sharing on or zero data retention approved for that model.